**Bringing a Claude Code cloud session into your terminal**

If a conversation lives in a Claude Code cloud session and you want it in the terminal in front of you, you can pull it over, provided that you have a claude.ai subscription. You select the session from a picker, and Claude Code then loads the conversation there. The command to type is `/teleport`, or `/tp` for short.